Asking a model to explain itself before it commits to a choice is a technique called chain-of-thought. For a support ticket, the explanation can weigh key terms, user intent and urgency level before a team is named. One prompt words the request like this:

```
First explain your reasoning, then provide your selection in this XML format:
```

The format that follows has `<reasoning>` tags for the explanation and then `<selection>` tags for the chosen support team's name. That instruction belongs to `selector_prompt`, inside the non-production Python sample `route` in Anthropic's December 2024 Claude Cookbook notebook "Basic workflows".